**Executing every tool request in a Claude message**

Before an application can run Claude's tool requests, it has to pick them out of the message, where each one is a block of type `"tool_use"`. Every such block is then passed on to a dispatcher that executes a single tool. The Python notebook in Claude Academy's Vertex AI course splits this work between two similarly named functions: the dispatcher below is `run_tool`, and the function that gathers the blocks and invokes it per block is `run_tools`.

```python
def run_tool(tool_name, tool_input):
    if tool_name == "get_current_datetime":
        return get_current_datetime(**tool_input)
    elif tool_name == "add_duration_to_datetime":
        return add_duration_to_datetime(**tool_input)
    elif tool_name == "set_reminder":
        return set_reminder(**tool_input)
```